**I use `aws-vault` with browser SSO and MFA, and honestly by the time I've found my phone and approved the login, Claude Code has already given up on my AWS credentials. Can I get it to wait longer for Bedrock auth?**

You can. Claude Code allows 60 seconds for resolving the AWS credential chain when it fills its credential cache, and `CLAUDE_CODE_AWS_CHAIN_RESOLVE_TIMEOUT_MS` raises that limit. The value is in milliseconds, not seconds, so two minutes looks like this:

```bash
export CLAUDE_CODE_AWS_CHAIN_RESOLVE_TIMEOUT_MS=120000
```

The variable is meant for cases like yours, where an interactive sign-in legitimately needs more time. It isn't the remedy for a `credential_process` helper stuck waiting on input it can't receive.